# How to Write the Chat Loop for a TypeScript MCP Client

These steps follow `chatLoop`, the terminal interface of the TypeScript client in the Model Context Protocol (MCP) tutorial "Build an MCP client" (2026-07-28). It reads queries with Node's `readline` and passes them to `processQuery`, the method that talks to Claude.

**1. Create the interface and handle both exit keys.** `rl.question()` does not reject by itself when standard input reaches end of file (EOF), which is what Ctrl-D produces. Connect the `close` event to an `AbortController` so that the pending question is released. In a terminal, readline also takes Ctrl-C for itself, so add a `SIGINT` handler that exits at once with code 130.

```typescript
const rl = readline.createInterface({
  input: process.stdin,
  output: process.stdout,
});
const ac = new AbortController();
const onClose = () => ac.abort();
rl.on("close", onClose);
rl.on("SIGINT", () => process.exit(130));
```

**2. Pass the signal to every prompt.** An abort lands in the `catch`, which leaves the loop.

```typescript
try {
  message = (await rl.question("\nQuery: ", { signal: ac.signal })).trim();
} catch {
  break;
}
```

**3. Handle local input before calling Claude.** The word `quit` exits, a blank line is skipped, and `clear` empties the history.

```typescript
if (message.toLowerCase() === "quit") break;
if (!message) continue;
if (message.toLowerCase() === "clear") {
  this.messages = [];
  console.log("\nConversation cleared.");
  continue;
}
```

**4. Undo a failed query.** Record the history length first. If `processQuery` throws, restore it, so that the next question doesn't resend the query that failed.

```typescript
const historyLength = this.messages.length;
try {
  const response = await this.processQuery(message);
  console.log("\n" + response);
} catch (e) {
  this.messages.length = historyLength;
  console.log(`\nError: ${e instanceof Error ? e.message : String(e)}`);
}
```